**The shape of `managedMcpServers` in Claude Code**

`managedMcpServers` (Claude Code v2.1.259 or later) takes an object keyed by server name. Each entry looks like an HTTP or SSE server in a project `.mcp.json` file and may include the optional `headers` and `oauth` members.

```json
{
  "managedMcpServers": {
    "search": {
      "type": "http",
      "url": "https://search.example.com/mcp"
    },
    "records": {
      "type": "http",
      "url": "https://records.example.com/mcp",
      "headers": {
        "X-Records-Key": "key-issued-for-all-claude-code-users"
      }
    }
  }
}
```

Header values are readable by anyone who can read the machine's managed settings, the user included. Use a credential issued for that whole audience, or omit `headers` so each user signs in with OAuth.